Sessions behind Claude Code's self-hosted Agent Proxy can, by default, send a request body and use methods other than `GET` and `HEAD` when calling `code.claude.com` or the Artifact host, `*.frame.claudeusercontent.com`. To restrict that, limit the methods or paths of the host. Sessions covered by the limit then receive only what your bundles permit for that host, in place of the default access. The tool for this, for any default-allowed Anthropic host, is a domain entry in a Claude Tag bundle, and it affects the sessions that bundle applies to.